**A queue of half-finished inspection reports**

Field technicians at a solar installer dictate notes, and Claude turns them into inspection reports. Some reports stop at the output limit, so the developer saves them in a table and plans to sweep the whole table into one bulk job on Friday.

Each saved row holds a resumption token from Resumable Messages, the beta feature for continuing a paused turn. The company uses Claude Models on Google Cloud (Google managed), where a request in a Google Cloud batch prediction job can't send a token. The Friday sweep therefore has no way to resume those turns.

Resume each report with a request outside any batch prediction job, from the Google Cloud project that received the token. Waiting for Friday has a second flaw: a resumption token expires 24 hours after the response that returned it.